Imagine an engineer who notices today that something odd happened with the team's Claude deployment in Microsoft Foundry three weeks ago. Whether it can be examined depends on how far back the activity logs reach. To support this kind of investigation, and to let customers see their usage patterns over time, Anthropic advises logging Foundry activity on a rolling basis of at least 30 days.